**Pairing session: what does Stop really stop in Claude Managed Agents?**

Two engineers were testing the Stop control of an app built on Claude Managed Agents (beta). The control sends a `user.interrupt` event.

**Ines:** I clicked Stop and got `session.status_idle` with `end_turn`. So the agent happened to finish by itself?

**Tomas:** You can't tell from that value. `stop_reason.type` is `end_turn` for an interrupted turn and also for one that completes normally.

**Ines:** It took a while to show up.

**Tomas:** The agent has to apply the interrupt first. A model response in progress stops immediately, but running tool calls can delay things. After that, `user.interrupt` appears on the stream and the idle event closes the turn. If you queued a `user.message` behind the interrupt, it starts the next turn.

**Ines:** On the other test session the idle event never came.

**Tomas:** That one has workflow runs open. An interrupt ends none of them, and a run that's running can keep the session `running`.

**Ines:** And the session with async tools?

**Tomas:** There the agent calls its tools from scripts that it writes. The interrupt also ends the unfinished scripts on the threads that it reaches, and it closes their calls.

**Ines:** What if an approval dialog is open for a call that closes?

**Tomas:** That's a weak spot in our handler. It only watches `agent.custom_tool_use`, asks a person when `evaluated_permission` is `ask`, and runs our custom tool after approval. If an interrupt or another client's denial closes the call during that wait, the tool still runs. The same handler leaves built-in and MCP confirmations unanswered, and it doesn't cope with a dropped stream or a restart.